**Separate endpoint for the newer style of project?**

*Some teams in our Claude Enterprise org use the new projects experience. Do I need another Compliance API integration to see those?*

You don't need a second listing call. The Compliance API project endpoints return both kinds of project in a single list, with the same fields on each.

The two kinds differ in what they are. A classic project bundles chats. In the new projects experience, a project is one ongoing conversation: Claude coordinates related work there and opens a thread for each task. The `is_coordinated` field tells you which you have, with `true` for the new experience and `false` for classic.

Identical fields don't mean identical behavior. New-experience projects differ in ID prefix, hold remote sessions instead of chats, and handle file IDs and deletion differently.